**Incident review: how one release job stored the same plugin build twice**

*What happened.* A Python job called Create a version in the Claude Platform Plugins API and received `429`. It waited for the `retry-after` interval and uploaded again. The plugin then held two versions with identical files.

*The reasoning that failed.* The author knew that a request answered with `429` stores nothing, and that `400`, `401`, `403` and `413` likewise store nothing and call for fixing the cause. Those readings describe a single request. With default settings, the SDK resends failed requests by itself, up to three sends for one upload call, and returns only the last response. An earlier send had stored the files, and the `429` came from a later one.

*Why it could not be cleaned up.* No Plugins API endpoint accepts an `Idempotency-Key`, so the server stored the repeat. A single version cannot be deleted.

*Changes made.*

1. The uploading client now sets `max_retries` to `0`, which makes each call one request.
2. Jobs that use the `ant` CLI keep automatic retries, because the CLI has no option to turn them off. After a final `429`, or a `409` with no `error_code`, these jobs check whether an upload was stored before they resend.
3. The `409` branch was rewritten. A `409` almost never means that the request stored files. For `plugin_name_taken`, the job first checks whether its own earlier attempt created the plugin. Other `409` responses follow the failure table of the endpoint that was called, Create a plugin or Create a version.